Endpoint detection and response (EDR) in Cowork, which runs an organization's EDR sensor inside the Cowork virtual machine, was in beta on macOS and Windows as of November 5, 2026. The beta covered Claude Team and Enterprise, as well as the Claude desktop app on Amazon Bedrock, Google Cloud Vertex AI, and Microsoft Foundry. It is deployed through MDM (device management) for supported vendors.